Code that modifies past turns before resending a conversation to the Claude API needs answers to several questions. Is this kind of edit checked? Does the model in use run the check? What does a failure do on that model? The mechanism in question is the prefix check, part of preserved thinking. Answers, plus guidance on handling both outcomes, are at `https://platform.claude.com/docs/en/build-with-claude/preserved-thinking/prefix-checks.md`.